**Receiving MCP events as they occur and telling streams apart**

An MCP client that wants events pushed to it keeps a long-lived request open for each subscription. On stdio several such streams share stdout, so every `notifications/events/*` message repeats the parent request's JSON-RPC `id` in `_meta`. That same `id` is what `notifications/cancelled` refers to. SEP-3415 (MCP Events extension, Final, created 2026-10-05) names the request `events/stream`. This confirmation belongs to the stream opened with `id` 1:

```json
{"jsonrpc":"2.0","method":"notifications/events/active","params":{"cursor":"historyId_99840","truncated":false,"heartbeatMs":15000,"_meta":{"io.modelcontextprotocol/subscriptionId":1}}}
```